**Finding out whether a model supports one context management strategy**

Whether a model supports a particular context management strategy is answered one level below the strategy's name in the Anthropic Terraform provider (`anthropics/anthropic`). For `compact_20260112`, the `anthropic_models` data source exposes the read-only Boolean at this path:

```
items.capabilities.context_management.compact_20260112.supported
```

The other two strategies, `clear_tool_uses_20250919` and `clear_thinking_20251015`, are shaped the same way, as nested objects with a `supported` flag of their own. That per-strategy flag is a separate attribute from the `supported` Boolean on the parent `context_management` object.